For a crochet-pattern generator written in Go, the developer built a home-made scheme: no reasoning for simple scarves, and a fixed token allowance for working out stitch counts on sweaters. She wants to keep both on Claude Sonnet 5.6.

Neither survives the move. Claude Sonnet 5.6 accepts a single thinking mode, adaptive thinking, in which the model itself determines when and how much to think. A Messages API request is valid in two forms: it leaves out the field (`Thinking` in Go and C#, `thinking` elsewhere), or it sets the type to `"adaptive"`. Turning thinking off or setting a thinking budget returns a 400 error.

Her scarf-versus-sweater distinction moves to effort, the only request parameter that controls how much Claude Sonnet 5.6 thinks. She can start the scarves at `low` and test a few levels for sweaters, beginning at `medium`.